**Checking vaults from a shell**

With an API key stored in the environment variable `ANTHROPIC_API_KEY`, a developer can view vaults from a terminal. The key travels as `Bearer $ANTHROPIC_API_KEY` in the `Authorization` header, next to the `anthropic-version` and `anthropic-beta` headers, and the host is `api.anthropic.com`.

```bash
curl https://api.anthropic.com/v1/vaults \
    -H 'anthropic-version: 2026-10-21' \
    -H 'anthropic-beta: managed-agents-2026-04-01' \
    -H "Authorization: Bearer $ANTHROPIC_API_KEY"
```

This curl command invokes `GET /v1/vaults`, the Claude API's beta List Vaults endpoint.